**Q: What kinds of custom agents does Anthropic suggest building? A short list, please.**

Anthropic's guide "Scaling agentic coding across your organization" (insights as of August 2025) gives five examples of specialized agents that teams can build on agentic coding platforms like the Claude Code SDK:

1. **Intelligent on-call automation**, which handles routine incidents.
2. **Migration and modernization specialists**, which are built for specific technology transitions.
3. **Continuous documentation engines**, which update technical documentation as code changes.
4. **Performance optimization agents**, which identify bottlenecks and implement optimizations.
5. **Regulatory compliance agents**, which audit codebases for compliance issues.

The guide introduces these as "a few examples" and then asks readers what types of agents they would build.